Oskar, a project manager at a furniture wholesaler, has approval to trial an AI assistant with a dozen sellers next month. His manager asks what has to be settled before day one, and Oskar needs an agenda for the kickoff meeting.

Anthropic's guide "Building an AI-native revenue organization," announced September 15, 2026, lists the setup decisions to make before piloting Claude in sales. There are five: owners, connectors, IT and security, success metrics, and spend visibility. Anthropic places these ahead of the pilot, and in the guide's three-phase rollout plan the set up phase likewise precedes pilot and scale. The last item addresses a complaint Anthropic says it hears from revenue leaders, that leadership has no visibility into usage and spend. Oskar can turn the five decisions into five agenda items and close each one before the trial starts.